A folder's rename or move doesn't always come from you, because Claude is able to rename and move folders located inside the ones you connect. When Claude Desktop on macOS 14 or later asks about keeping a relocated folder connected to a cloud session, consider two things: whether you relocated it yourself, and whether you told Claude to. If neither is true, decline the prompt by clicking **Not now** instead of **Keep connected**.